List Connector Request Blocks (`GET /v1/organizations/connector_request_blocks`), part of the beta Connectors API for Claude Enterprise organizations, accepts two kinds of credentials. One is an Admin API key with either the `read:connectors` or the `read:org_audit` scope. The other is a Compliance Access Key with the `read:compliance_org_data` scope, which is accepted only while the Compliance API is enabled.